**Q: What fields come back when I list ZDR eligibility list versions, and why is there a hash in there?**

On the Claude API, the beta request that lists versions of Anthropic's zero data retention (ZDR) eligibility list returns a `data` array and `next_page`:

```json
{
  "data": [
    {
      "type": "eligibility_list",
      "id": "elst_011CZkZEw1jJdr7oATSiWoB2",
      "policy": "efs_edc_20261119",
      "file": {
        "size_bytes": 8012345,
        "sha256": "9f86d081884c7d659a2feaa0c55ad015a3bf4f1b2b0b822cd15d6c15b0f00a08"
      },
      "created_at": "2026-12-01T17:00:00Z"
    }
  ],
  "next_page": null
}
```

The `file` object lets you verify the CSV that you download by `id`. Before using that file, compare its size with `size_bytes` and its SHA-256 hash with `sha256`. Both must match. When either value differs, download the whole file again.